**`eager_input_streaming` alongside the computer use toolset**

`eager_input_streaming: true` is the per-tool setting for fine-grained tool streaming in Claude API requests that include `computer_toolset_20260801`. Put it on each user-defined tool that needs fine-grained streaming. It takes the place of the `fine-grained-tool-streaming-2025-05-14` beta header, which causes a 400 error when sent with the toolset. Dropping the header without adding the field is easy to miss, since fine-grained streaming then switches off and no error is raised.

```json
"eager_input_streaming": true
```